`github_repository` is a session resource type in self-hosted Claude Managed Agents, and it works with any Git host that you have allowed, GitHub or otherwise. Add it when you create the session, supplying the repository's HTTPS URL and an access token. The Accessing GitHub requests (https://platform.claude.com/docs/en/managed-agents/github), token rotation included, work on your own server. Look at who has commit access first: anyone who can commit can instruct the agent through skills in the repository's `.claude/skills` directory.